**False failures and false passes in one eval**

Scores for a Claude application can be too low because good answers were rejected, or too high because bad ones were accepted. Each error tends to come from a different grader type. String comparison, exact or substring, produces false failures, repaired by normalising both sides or allowing a few equivalent forms. Test suites can produce false passes, revealed when a purposely incorrect yet believable solution gets through. A sound grader is neither overly rigid nor too lenient.